**Does a stopped Claude Tag task need to be redone?**

Whenever Claude halts halfway through a job in Slack, Mei, a backend developer, opens a new thread and retypes her whole request, assuming everything is gone. That habit is usually unnecessary.

With Claude Tag, the Claude app for Slack channels and DMs, a message about stopping mid-task means a session started and then stopped partway through. For most of these messages, including those about API server errors and rate limits, the work is still there, and the same thread picks up where it stopped. Mei should stay in the original thread and follow what the message says.

A disconnect is the exception. Work that existed only on the machine running the session can be lost. After a disconnect, Mei should check the earlier files and drafts and ask Claude to redo anything missing.